A social worker opens her mail and finds a letter from the state body that issued her license. She has never dealt with anything like it and wonders whether Claude can help her understand what she is facing.

One option is BoardWise, a plugin listed on the Claude marketplace under the line "Calm board-defense guidance for licensed pros." BoardWise is an MCP server, a set of tools that Claude can use, and it is built for licensed professionals facing state licensing-board matters. The listing describes it as read-only and educational: its responses are general educational information and are not legal advice. To start, she goes to the BoardWise page on the Claude marketplace and selects "Add to Claude," which opens in a new tab.